After pointing a code-review agent at the company's model proxy, a developer finds the wrong credential arriving there. The agent runs on a self-hosted Claude Managed Agents server with the default `anthropic` provider. The developer set `ANTHROPIC_BASE_URL` to the proxy, or model gateway, and put its credential in `ANTHROPIC_AUTH_TOKEN`, yet the gateway receives the old Claude API key.

The cause is the leftover `ANTHROPIC_API_KEY`. While it is still set, the server sends that key to the gateway instead of the token. It must be removed in the same change that introduces `ANTHROPIC_AUTH_TOKEN`.

Where the key lives depends on the install. On Docker Compose, it is in `.env`. On Kubernetes, it is in the `cma-server-upstream` Secret, which has another name when the server values file contains `earlierNames: true`.